**How strict is the URL comparison between a vault credential and an MCP server in Claude Managed Agents? Byte for byte?**

It is looser than that. Claude Managed Agents (beta) takes the `mcp_server_url` on the vault credential and the `mcp_servers[].url` in the agent definition, normalizes both, and then compares them. Normalizing lowercases the scheme and host and strips default ports and trailing slashes. Against an agent URL of `https://mcp.example.com/tools`:

| Credential URL | Result |
| --- | --- |
| `https://MCP.Example.com/tools/` | Match |
| `https://mcp.example.com:443/tools` | Match |
| `https://mcp.example.com/other` | No match: different path |
| `https://eu.mcp.example.com/tools` | No match: different subdomain |
| `https://mcp.example.com:8443/tools` | No match: non-default port |

A different path, subdomain or non-default port survives normalization, so each of those three still prevents a match.